**Why covering one team took eight calls**

Checking Q3 spending for an engineering team of eight took claude-sonnet-4-6 eight separate tool calls in the Claude Cookbook's November 24, 2025 tutorial on Programmatic Tool Calling. The mock expense API there is designed to require multiple invocations, and its expense lookup accepts one employee and one quarter at a time. Using traditional tool calling on the Claude API, the model repeated the request from ENG001 up to ENG008, changing only the ID. The last input was:

```json
{"employee_id": "ENG008", "quarter": "Q3"}
```

The tool that takes these `employee_id` and `quarter` inputs is `get_expenses`.